Farida is building a small internal dashboard and wants to show just five workspaces for each federation rule in her Claude API organization. She asked the API for five results and received the entire list.

On the List Federation Rule Workspaces endpoint, `GET /v1/organizations/federation_rules/{federation_rule_id}/workspaces`, the optional `limit` query parameter is defined as the number of results per page, with a default of 20, a minimum of 1 and a maximum of 100. The endpoint accepts it, but it has no effect, because all workspace enablements are returned in one response. The default of 20 therefore does not cap the output either. Farida can drop `limit` from the request and trim the `data` array in her own dashboard code.